A postdoc starting fresh after a finished project has a vague interest in a new area and a crowded calendar. He wants to know what to do in the next seven days. The Skill 9 Meta-Framework, the file that orchestrates the full workflow of the scientific-problem-selection skill in Anthropic's bio-research plugin, gives four steps for the first week.

First, he blocks time in his calendar, 1-2 hours to start. Second, he gathers his context: background, goals and constraints. That can mean his field and position, the lab's resources, his timeline, and whether he is aiming at a publication or a funding application. Third, he begins Skill 1 (Intuition Pumps), the ideation stage, which generates 2-3 project ideas and ends in a 2-page Problem Ideation Document. Fourth, he tells Claude his starting point, which here is a vague area of interest.